If a newly created host rule seems to have no effect in a Claude Tag channel, confirm that its Bundle is attached there or to the workspace. Those rules, called domain entries, allow or block hosts in the channels and workspaces that have the Bundle attached, and each place where they should apply needs that attachment. In the Claude Tag API (beta, Claude Enterprise only), the Bundle is addressed by an ID beginning `capp_`, while a single domain entry has an ID beginning `apr_`.